The contributor guide for the Anthropic SDK for C# (CLAUDE.md in anthropics/anthropic-sdk-csharp) warns against "Throwing on data the SDK doesn't recognize." It notes that Claude API responses can carry enum values, block types and fields that the SDK version in use doesn't model. Code should enumerate the cases it handles and pass everything else through untouched. The guide singles out streaming and middleware code, where an exception tears down the caller's response.